For Zoom webhooks and event validation, the value a developer needs is the Secret Token, found in Zoom Marketplace under Event Subscriptions. This guidance comes from the environment variables hub of the Zoom plugin for Claude, a normalization map of `.env` keys in the anthropics/knowledge-work-plugins repository. The hub lists two variable names together for that purpose: `ZOOM_WEBHOOK_SECRET` and `WEBHOOK_SECRET_TOKEN`.